Amara is building an internal dashboard that shows several kinds of objects fetched from Anthropic's API. Her rendering code needs a reliable way to recognise the records that describe where an agent's saved notes live, and she wants to know what to call that shape in her own code.

When she calls the Claude API's beta Retrieve a Memory Store endpoint, `GET /v1/memory_stores/{memory_store_id}`, the return value is a `BetaManagedAgentsMemoryStore` object. It represents a memory store, the named and workspace-scoped container for agent memories in Claude Managed Agents. Its `type` field reads:

```json
"type": "memory_store"
```

Amara can branch on that `type` value to choose the right dashboard card, and she can name her data model after `BetaManagedAgentsMemoryStore` so that it matches Anthropic's term.